An admin at a farm-advisory software company has the Verification Portal open and is about to click accept so that clients can start applying this week. The product reaches Claude through a cloud platform, and Anthropic said that its end customers (business clients) apply directly for zero data retention (ZDR) on Covered Models.

The click should wait. A platform on a cloud provider contacts its Anthropic account team before accepting the Platform Zero Data Retention terms, because the team might need to set up access first. The cloud setup also doesn't change where client records come from: user profiles (one per end customer) and enrollment links (which customers apply from) are still created from an organization on the Claude API. That organization is set to **Customer use** in the portal and has no HIPAA readiness. A company without one asks its account team.